"Budget stay tonight under €150" and "romantic spa hotel in Paris" are sample natural-language requests for finding an Accor hotel with Claude. Besides asking in this way, a user can weigh options against each other and explore the surroundings, with booking taking place on ALL.com. That is how the Claude marketplace listing describes the plugin that handles such requests, ALL Accor.